**I'm writing a fixture for the happy path. In what order do events show up when a workflow run succeeds?**

In Claude Managed Agents (beta), a workflow run executes a program that the agent wrote to run many agents. A typical successful run looks like this on the session's event stream:

1. `workflow_run.created`, with the run's name and its `phases`.
2. `workflow_run.status_running`.
3. Phase events (`workflow_run.phase_started`, `workflow_run.phase_ended`), plus one `session.thread_created` for each thread that the run creates, carrying the run's `workflow_run_id`.
4. `workflow_run.status_ended` with `result: {"type": "completed"}`.
5. The agent's answer, and `session.status_idle` with `end_turn`.

The answer comes after the run's end. Note also that `completed` means the workflow finished running. It doesn't say whether the work passed.